**Troubleshooting: long cases in a Claude API eval keep scoring zero**

**Symptom.** Cases with long prompts or long expected answers fail more often than short ones, and the failing outputs appear to end early.

**Likely cause.** Token limits are clipping the cases. A truncated response is easily mistaken for the model deciding that it was finished, so the grader marks it wrong. This is a case of conflation, the central failure of harness code, in which an artifact that the model did not cause (a truncated response, an infra error, a broken tool, a retry delay) shares a column with genuine results and gets attributed to the model.

**Check the limits.** Find the longest prompt in the case set and the longest answer that could plausibly be correct. Compare them with the configured context window and with `max_tokens`. No case should be clipped by either limit.

**Check the result rows.** Each row in `results.jsonl` that produced output should include `stop_reason`. When the response reached `max_tokens`, the row should also have `status: truncated`. With that marker, the clipped answer stays visible and is counted, but it is not averaged in as incorrect.

**Check the grader.** In detection, classification and retrieval evals, "none" can be a valid answer, and a clipped output may be mislabeled in the other direction. A truncated, empty, crashed or unparseable output is a failure to answer. It differs from the model stating a negative such as "no vulnerabilities found." If the grader gives both the same label, a runner that errors on every input is indistinguishable from one that searched carefully and found nothing.